Four standard hints feel too few to Anneke, who runs an MCP server for a video-editing studio. She wants richer labels on her tools and a way to indicate which model suits a heavy tool, and she has been inventing custom conventions in tool descriptions.

Two Model Context Protocol proposals address these themes. SEP-1984, "Comprehensive Tool Annotations", was authored by @sambhav. SEP-2417, "Model Preferences for Tools", was authored by @ProductOfAmerica. A SEP is a proposal to change the MCP specification, and both of these had Draft status as of the MCP Tool Annotations Interest Group charter dated 2026-04-20. The group placed both on its initial discussion agenda, a list that is not exhaustive and will evolve. Anneke can share her studio's use case with the group, remembering that it only makes recommendations and that specification changes come through the SEP process.